# Reference card: fields that come back with IP allowlist errors

The IP allowlist endpoints of the Claude Admin API (beta, header `anthropic-beta: admin-ip-allowlist-2026-10-22`) use the standard Claude API error format. A client finds the specific code in `error.details.error_code`, and some codes place a helpful value beside it in `error.details`.

| Code | Status | Companion field | Action |
| --- | --- | --- | --- |
| `ip_allowlist_would_lock_out` | 400 | `current_ip` | Add a range covering that address. |
| `ip_allowlist_duplicate_range` | 400 | `ip_range` | Keep one entry for that network. |
| `ip_allowlist_range_too_broad` | 400 | `ip_range` | Split it into narrower ranges. |

**`current_ip`.** The lockout error arises when the allowlist is on and the submitted list omits the caller. Its sibling, 400 `ip_allowlist_cannot_remove_last_range`, refuses an empty list while the allowlist is on: keep a range, or turn the allowlist off in settings first.

**`ip_range` for duplicates.** The API normalizes entries, so different text can name one network. `203.0.113.5/24` is stored as `203.0.113.0/24`, `203.0.113.5` as `203.0.113.5/32`, and `2001:DB8:0:0::/48` as `2001:db8::/48`.

**`ip_range` for breadth.** An added range can be at most `/8` for IPv4 or `/32` for IPv6. Growth past 1,000 ranges returns 400 `ip_allowlist_too_many_ranges`, solved by removing or combining ranges. A range or list already over these limits can stay.

**Two 409 codes.** `ip_allowlist_version_mismatch` means the `ip_ranges_version` sent differs from the stored list's, so read again, reapply the change and resend. That version depends only on the ranges: identical lists share it whether the allowlist is on or off. `ip_allowlist_busy` means another change to the organization was in progress, and the request can be resent after a few seconds.

**A plain 400.** The body, a range, a query parameter or the `anthropic-version` header is invalid. The message names the field to fix.